**Self-check: true or false on Claude API tool search**

The statements below concern the tool search tool, which loads deferred tools (`defer_loading: true`) into context on demand, on supported models such as `claude-sonnet-4-6`.

**1. A malformed regex pattern in a search gives an HTTP 400.**
False. Failures during search execution come back with status 200 and an error block in the body:

```json
{
  "type": "tool_search_tool_result",
  "tool_use_id": "srvtoolu_01ABC123",
  "content": {
    "type": "tool_search_tool_result_error",
    "error_code": "invalid_tool_input",
    "error_message": "Invalid regular expression pattern: missing ) at position 1"
  }
}
```

A pattern longer than 200 characters yields the same code.

**2. A search that times out reports `execution_time_exceeded`.**
False. The API defines that value, yet tool search reports a timeout as `unavailable`, the code for a search that couldn't run. Exceeding the rate limit for search operations gives `too_many_requests`.

**3. Deferring every tool, including the search tool, stops the request from being processed.**
True. The result is a 400 `invalid_request_error`: "At least one tool must have defer_loading=false. All tools cannot be deferred." Sending the search tool without the flag, as in `{"type": "tool_search_tool_regex_20251119", "name": "tool_search_tool_regex"}`, resolves it.

**4. Tools reached through the MCP connector are deferred by editing each tool definition.**
False. The setting lives on the `mcp_toolset` entry, in `default_config` for an entire server or in `configs` for single tools.

**5. A client-side search tool that you wrote should reply with a `tool_search_tool_result` block.**
False. That block type is internal to Anthropic's server-side search. Your own implementation always returns a standard `tool_result` containing `tool_reference` blocks, the pointers that name discovered tools.